# Troubleshooting: old output appears after `interrupt()` (Python Agent SDK)

**Symptom.** A program using `ClaudeSDKClient` from the Python Agent SDK interrupts a task, sends a new request, and reads messages that belong to the cancelled task. The code usually looks like this fragment from inside an `async with ClaudeSDKClient() as client:` block:

```python
await client.interrupt()
await client.query("Just say hello instead")
async for message in client.receive_response():
    print(message)  # messages from the interrupted task
```

**Cause.** `interrupt()` only sends a stop signal. The message buffer is left as it was, so whatever the interrupted task had already produced is still waiting in the stream, including its `ResultMessage`, the message that ends a response. Because `receive_response()` yields messages until and including a `ResultMessage`, a single loop placed after the new query returns the interrupted task's output and never reaches the new answer.

**How to confirm it.** Print `terminal_reason` on the `ResultMessage` that the loop delivers. For an interrupted turn the value is `"aborted_streaming"` or `"aborted_tools"`.

**Fix.** Drain the leftover messages before moving on. The working order is to interrupt, run one `receive_response()` loop to consume the old task, send the new query, and run a second loop for its reply. `ResultMessage` is imported from `claude_agent_sdk`.

```python
await client.interrupt()

async for message in client.receive_response():
    if isinstance(message, ResultMessage):
        print(f"Interrupted task: terminal_reason={message.terminal_reason!r}")

await client.query("Just say hello instead")

async for message in client.receive_response():
    print(message)  # the new response
```